4003 Invalid Parameter is a Zoom Meeting SDK error that is common on Web "start" flows. According to the Meeting SDK Signature Playbook in the partner-built Zoom plugin for Claude, it stems from a role mismatch or from missing host requirements. The playbook adds that host start flows often need a ZAK. In the signature's `role` field, `1` means start as host and `0` means join as attendee.